**The POST to exchange my authorization code timed out. Codes are single-use, so retrying is dangerous, right?**

Retrying after a timeout is safe, even though the code does work only once. In Linked billing (beta, for Claude Platform OAuth apps), your back end trades the code from the customer's approval for a connection ID and OAuth tokens at `auth.claude.com`. A timeout leaves two possibilities. If the first attempt never arrived, sending the same code again succeeds, provided you're inside the code's 5-minute lifetime. If the first attempt did arrive, the second one gets `invalid_grant` and alters nothing; you then check whether the customer ended up linked.